# Automatic import in Claude Desktop: where the work stays and where it goes

An organization can move its Claude Desktop fleet from MDM, a bootstrap server, or in-app configuration to the Enterprise Admin Console. Users' earlier work remains on each device after the move. Automatic import is the feature that makes it appear under the organization: the app copies the work on the same device, and it does so without asking the user.

On Claude Desktop 5.11492.0 or later, the migration runs in the background. The originals are left in place, so every migrated session takes up disk space a second time.

Whether automatic import starts out on depends on the inference provider that the console gives the user.

| Provider given by the console | Default |
|---|---|
| Claude Platform on AWS | Off |
| Claude Models on Google Cloud (Anthropic managed) | Off |
| Microsoft Foundry | Off |
| Any other provider | On |

Under the three providers with an off default, users begin with an empty history, and nothing is copied until an admin turns automatic import on.

The copy is local, but using the copied work is not. Claude Desktop sends migrated work to the provider that the console gives the user, even when the user did that work with a different provider. The moment differs by kind of item:

- A scheduled task that arrives turned on runs on the console's provider at its next scheduled time.
- Memory and instructions go to that provider in new conversations.
- Chats, tasks, and Code sessions go there when the user continues them.
- Chats and tasks also go there when Claude reads them from another conversation.